# How to open a pull request in Claude Code and return to it later

Claude Code can create a pull request (PR) from a single request:

```text
create a pr for my changes
```

To see each stage as it happens, split the job into three prompts instead.

1. Get a summary of the work first.

   ```text
   summarize the changes I've made to the authentication module
   ```

2. Have Claude generate the PR.

   ```text
   create a pr
   ```

3. Improve the write-up.

   ```text
   enhance the PR description with more context about the security improvements
   ```

Whichever route you take, review the generated PR before submitting it, and ask Claude to highlight potential risks or considerations.

## Getting back to the session

A session becomes linked to a PR when Claude creates that PR with `gh pr create` or `glab mr create`. The link is also made when Claude works on a PR that already exists, so Claude does not need to have opened the PR itself.

Once the link exists, the PR leads you back to the conversation. From your shell, run the command below, replacing `1234` with your own PR number:

```bash
claude --from-pr 1234
```

This opens the session picker, narrowed to the sessions that are linked to that PR. If you have the PR's address rather than its number, open the `/resume` picker and paste the URL into its search.